Claude in Chrome is an extension that lets Claude work on the page users already have open in Chrome. It uses the accounts that those users are already signed in to. Setup means deploying or installing the extension. On Team and Enterprise plans, an organization can turn on Claude in Chrome, the browser built into the Claude desktop app, or both.